Finishing the Claude for Government tenant setup wizard once does not mark the tenant as permanently done, because the wizard checks the tenant's live state. Imagine that an administrator later removes the only routing rule, the rule that decides which organization a person lands in at sign-in. The readiness checklist is no longer satisfied, and until it is again, the tenant admin pages show the **Resume setup** banner once more.